**Which headers does Archive Agent take? Types too, please.**

The beta Archive Agent endpoint for Managed Agents in the Claude API (`POST /v1/agents/{agent_id}/archive`) defines three headers, each marked optional:

- `anthropic-version`, a string
- `anthropic-beta`, an array of `AnthropicBeta` values
- `anthropic-workspace-id`, a string

Only `anthropic-beta` is an array, and the other two hold a single string. Although they are typed as optional, the example requests for the Claude API, Claude Platform on AWS and Google Cloud (Anthropic managed) all send `anthropic-version: 2026-10-21` and `anthropic-beta: managed-agents-2026-04-01`. The Claude Platform on AWS example is the one that also sets `anthropic-workspace-id`.